**Q: Customer matched the eligibility list. Is ZDR on for them now, or do they need to sign up somewhere?**

It isn't on yet, and the remaining work is yours. Matching Anthropic's eligibility list doesn't activate zero data retention (ZDR) for Claude. As the platform, you have two more steps before offering ZDR to that end customer: mark them as eligible, and separate their traffic from the traffic of end customers who aren't eligible. The end customer has nothing to do.

While you match, keep a record for every end customer with the list version's ID (it begins with `elst_`), the date, and the result. Marking an eligible end customer requires that version ID.